**Q: Does Claude Code have to run my whole build just to find out that an edit broke the types?**

Not if the LSP tool is active. That built-in Claude Code tool gives Claude code intelligence from a running language server. After each file edit, it automatically reports type errors and warnings, so Claude can fix the issues without a separate build step.

The tool needs setup first. Claude Code keeps it inactive until you install a code intelligence plugin for your language, and you install the language server binary yourself. In cloud sessions Claude Code doesn't start plugin language servers, so the automatic error reports aren't available there.